The Convex connector is a listing in the Claude marketplace on claude.com that connects Claude to official Convex guidance for building full-stack JavaScript and TypeScript applications. Once it is added to Claude, a developer can get three kinds of help inside the conversation: setup instructions, integration guidance and advice on scaling. Its listing sums up the offer in one line: "Get Convex setup instructions, integration guidance, and scaling advice directly in Claude."